A support engineer finishes signing in to her company's helpdesk in the browser, returns to Claude Code, and finds an error with two different addresses in it. She wants to know which is which.

The helpdesk is an MCP server that uses OAuth, and Claude Code shows this error in the `/mcp` server menu after the browser step:

```text
Issuer mismatch in authorization response (RFC 9207): expected "https://auth.example.com", received "https://other.example.com"
```

The authorization server, which handles the sign-in, redirects back to Claude Code at the end. That redirect carried an `iss` parameter, naming an issuer, that didn't match what Claude Code expected. The `expected` address is the issuer from the server's OAuth metadata. The `received` address is the `iss` value that the redirect carried. She can retry from `/mcp` and, if the error repeats, report it to the server operator.